**Triage notes: three change requests for a cached travel-booking agent on the Claude API**

The agent runs long multi-turn sessions with prompt caching. Each request below was checked against the three mid-session changes that invalidate the cache: editing the system prompt, switching models, and adding or removing tools.

**Request 1: "Drop to a cheaper model while the agent sorts fare results, then switch back."**
Declined as written. Switching models mid-session invalidates the cache. The accepted version keeps the main loop on one model and spawns a subagent, a separate agent given only the sub-task, on the cheaper model. If the project moves to Managed Agents, that subagent is expressed as a `multiagent` roster entry.

**Request 2: "Add the car rental tools to `tools` once a traveler mentions driving, and remove the rail tools."**
Declined as written. Adding tools and removing tools both invalidate the cache when done mid-session. The accepted version uses tool search, a feature in which Claude searches the tool set and loads the schemas it needs. Tool search appends schemas and does not swap them, so the existing prefix is preserved when car rental tools come into play.

**Request 3: "Rewrite the system prompt on each turn to include the current itinerary stage."**
Declined. The system prompt has to stay unchanged for the session, because each edit would invalidate the cache.

**Outcome.** Two of the three goals ship in a different form: cheaper sorting through a subagent, and dynamic tool discovery through tool search. For the length of a session, the harness does not edit the system prompt, change the main loop's model, or add or remove tools itself.